**The link opened, but there is nowhere to add a key**

You followed `https://platform.claude.com/data-controls/retention#encryption-keys` to start adding a customer-managed encryption key (CMEK) on Claude Platform, and the Data retention page loaded without **Encryption keys** or its **Add key** button. Look at the top of the page in the Claude Console, open the dropdown menu there, and select **Organization**.